**Per-image limits on Claude Sonnet 5.6**

Claude Sonnet 5.6's limits for each image are 2,576 pixels on the long edge and 4,784 visual tokens. On Claude Sonnet 4.6, Claude Sonnet 4.5, Claude Sonnet 4 and Claude Haiku 4.5, the limits are 1,568 pixels on the long edge and 1,568 visual tokens. The higher limits affect cost: a 2,000×1,500 image uses about 2.5 times as many tokens on Claude Sonnet 5.6.